**Q: My understanding is that Claude stops after the first clip of a multi-part QuickDesign UGC video even in auto mode. Correct?**

Correct. The QuickDesign plugin's UGC video pipeline sets a hard-stop visual-approval gate after Segment 1 renders in any multi-segment plan, and it states that the gate does not compress in auto mode. Until approval, Claude does not extract audio or generate Segments 2..N.

The reason is voice continuity. Segment 1's audio is locked into every later segment, so a wrong voice, a wrong avatar identity, a mispronounced word or off-brand framing in Segment 1 multiplies the wasted spend by N, the number of segments. The pipeline notes that this multiplier is the same however patient the user is. Single-segment plans skip the gate.